People who want to work with their answering service from Claude can find a plugin for that purpose in the Claude marketplace. The plugin goes by the name Kauneonga, and the company credited with making it is Kauneonga LLC. Its marketplace page, at claude.com/marketplace/plugins/kauneonga, marks the plugin as "Anthropic verified".